A student publishes a free trip-planning tool with no sign-in. It numbers plans in order, 101, 102, 103, and keeps them forever, until a friend types the next number and opens a stranger's plan.

The tool is an unauthenticated Model Context Protocol (MCP) server, and its plan numbers are explicit state handles, identifiers the server mints for the model to pass into later calls. SEP-2567 (created 2026-03-11, Final status) notes that with no auth context to check, the handle is a capability token. Its guidance has three parts: generate the handle with at least 128 bits of cryptographically secure entropy, never derive it from predictable inputs, and give it a bounded lifetime.

This matches "anyone with the link" share URLs and password-reset tokens. Anyone who obtains an exposed handle has access for its lifetime, so the student replaces the counter with secure random values and sizes the expiry accordingly.